**Q: My understanding is that if the Zoom Meeting SDK for Windows renders video for me, I can't pop one person's video out into its own window. Is that right?**

That's correct. In the SDK-rendered approach (`ICustomizedVideoContainer`), video elements are regions within one container, and each container has a single rendering surface, so individual videos can't go into separate windows. The Meeting SDK (Windows) skill of the partner-built Zoom plugin in anthropics/knowledge-work-plugins names further limits: you get no raw video frames, can't apply custom filters or effects, and can't render in your own graphics engine. It recommends this approach for standard meeting applications, apps that need a meeting window with video, rapid development with less code, and cases that need no pixel-level access.